**`session_id` and `error` on a deployment run**

`session_id` and `error` report the outcome of a deployment run in Managed Agents (beta, Claude API). Exactly one of the two is non-null on any run. `session_id` holds a string on success and is null when session creation failed. `error` holds an object on creation failure and is null on success. A successful run returned by `GET /v1/deployment_runs` contains fields like these:

```json
{
  "type": "deployment_run",
  "session_id": "session_id",
  "error": null
}
```